**Q: My zip for Claude Tag got refused at upload. It's small, and it has three plugins in it, each with its own manifest. What's wrong?**

The three manifests are the problem. An archive uploaded for Claude Tag through organization settings is rejected if it contains more than one `.claude-plugin/plugin.json`, the plugin's manifest file. Split the plugins into separate archives so that each holds just one.

While repackaging, check where the manifest sits, because placement is the other cause of rejection. The `.claude-plugin/plugin.json` has to be at the archive root or inside a single top-level folder. A manifest buried deeper, for example under two nested folders, makes the upload fail even when it is the only one.